A developer at a translation agency sends a long, cached style guide with every job. One request is refused, and she wants to rerun it on another model without paying full cache-creation prices for that prefix again.

The Claude API's beta Create a Message Batch endpoint (`POST /v1/messages/batches`) accepts an optional `fallback_credit_token` in each request's `params`. She copies the token from the refusal's `stop_details` into the retry:

```json
{"fallback_credit_token": "<token from stop_details>"}
```

The retry's cache-creation tokens for the prefix that was warm on the refused model are then billed at the cache-read rate, which differs by model.

The conditions are strict. The same organization and workspace must redeem the token, with the same request body, on an eligible fallback model, on the same platform, and within 5 minutes of the refusal. A mismatch on any of these returns a 400 error.